# Glossary: fallback credit terms

Fallback credit is a Messages API beta (`fallback-credit-2026-07-01`) that makes it cheaper to retry a refused request on a different model. These entries define the names that appear around it.

**`fallback_credit_token`.** A value in a refusal's `stop_details` that you send back on the retry. Some refusals don't include one.

**`fallback_has_prefill_claim`.** A flag in `stop_details`. When it is `true`, the fallback model can continue the partial answer. If the refused request also ran server tools, continuing becomes the only way to use the token.

**`usage.fallback_credit`.** The field on the retry's response that reports what became of the credit. Success reads `"fallback_credit": { "status": { "type": "redeemed" } }`.

**Credited tokens.** The tokens billed at the cache-read price because of the token. After redemption they are counted in `cache_read_input_tokens` and are absent from `cache_creation_input_tokens`. One redeemed retry shows 100000 in the first field and 0 in the second, alongside 32 `input_tokens` and 264 `output_tokens`.

**`resumption`.** The setting that turns on Resumable Messages. A request using it may not carry `fallback_credit_token`, and its refusals report `null` for both `fallback_credit_token` and `fallback_has_prefill_claim`. The resumption token provides the same credit instead.

**Caller identity.** What the token is bound to on Amazon Bedrock, Amazon Bedrock (bedrock-runtime), and Claude Models on Google Cloud (Google managed). Those three platforms don't have workspaces.